**Q: We're about to load-test our app against the Claude API, and I'd like to know our real per-minute ceilings first. Where can I look them up?**

Open the Rate limits page in the Claude Console at `https://platform.claude.com/spending/rate-limits`. That is where you view your organization's Claude API rate limits, meaning the maximum number of requests per minute (RPM) and tokens per minute (TPM). Those limits come from your usage tier, the level your organization is placed on automatically. Because an organization can move to a higher tier over time, read the current values there before the test instead of relying on numbers someone noted earlier.